**API key activity types in the Compliance API**

`api_key_created`, `admin_api_key_created`, `admin_api_key_deleted` and `admin_api_key_updated` are activity types in the Claude API's Compliance API feed, `GET /v1/compliance/activities`. The first is logged when a new API key is created. The other three concern admin API keys: `admin_api_key_created` marks the creation of one, `admin_api_key_deleted` marks its deletion, and `admin_api_key_updated` marks a rename, an activation or a deactivation.